Anthropic's webinar "Claude for Business Development Representatives" includes a lesson on creating a repeatable workflow for a team. It teaches how to turn hours of manual account research into an outreach-ready workflow. A team can build that workflow using the same Claude Cowork connectors and skills.